**What `io.modelcontextprotocol/logLevel` permits an MCP server to send**

`io.modelcontextprotocol/logLevel`, when present in the `_meta` of a Model Context Protocol (MCP) request, sets a severity threshold for that request's logs. The server MAY then send `notifications/message` log notifications at or above the requested level. They travel on the response stream of that request and come before the final response. Because the wording is MAY, the server is allowed but not obliged to send them. These rules come from protocol version `2026-07-28`, in which Logging is deprecated.